Two Claude API requests that differ only in model can run at different levels on the cost-quality scale when neither names a level. Sent to Claude Opus 5, the request gets `high`. Sent to Claude Opus 5.5, Claude Opus 5.6 or Claude Sonnet 5.6, it gets `medium`. A Go team that wants `high` on those three models has to ask for it explicitly. These values are the defaults of effort, which the Anthropic Go SDK exposes as `Effort` under `OutputConfig`.